`compliance_review_notice` is the `type` of a Safety Notice, a message from Anthropic, in the beta Safety Cases API of the Compliance API. The object also has `id`, `organization_id`, `case_ids`, `kind`, `created_at`, `message`, and `respond_by`, which is `null` when the notice has no deadline. A Safety Notice file carries the same fields, except that it lacks `type` and `organization_id` and includes `schema_version`. In this example, the `message` is shortened:

```json
{
  "type": "compliance_review_notice",
  "id": "rvn_01Jt5Yw2MnQx8VbK4zRcHd6F",
  "organization_id": "abcdef01-2345-6789-abcd-ef0123456789",
  "case_ids": ["rvc_01Hq3Zt8KpWv5NcR2yLbXs7D"],
  "kind": { "type": "response_requested" },
  "created_at": "2026-11-27T18:00:00Z",
  "message": "Anthropic has found no valid response to the Case in case_ids.",
  "respond_by": "2026-11-30T18:42:07Z"
}
```